**A tutorial mentions `/voice` and `/chrome`, but neither is in my Claude Code slash command menu. Were they removed?**

Your authentication setup is one possible reason. Claude Code 2.1.84, released March 26, 2026, began hiding slash commands that are unavailable for the current auth setup. Before that release, such commands were still shown.

The release named `/voice`, `/mobile`, `/chrome` and `/upgrade` as examples, and the list was not exhaustive. Under that change, a command missing from your menu can simply be unavailable for the way you are authenticated, while someone with a different auth setup may see it. Run `claude --version` to check whether your install is 2.1.84 or later.